Fresh files appear in the bucket before a single test call has gone out, which puzzles the developer adding a warranty-claims assistant at an appliance maker. The company's product-manual search tool lives in another workspace and has been sending data to that same bucket for weeks.

Reusing an organization's existing bucket is allowed for Enterprise Frontier Safeguards (EFS, in beta) on Claude Models on Google Cloud (Anthropic managed), but it removes the usual signal. Normally a team watches for the first new object under `safeguards-data/slab/` in the organization's folder and waits 10 more minutes. When another workspace already sends data to the bucket, new objects don't show that the change took effect for the new workspace.

The step that applies here is to ask the Anthropic account team before sending real traffic. Meanwhile, the warranty workspace gets only test requests with no sensitive data.